Ravi, a contractor on a hospital booking app, went to claude.ai to copy the link for his client's component library. The entry carries the tag **Standalone**, and the library was set up by the client's lead designer.

He needs that link for Claude Code's `/design-sync` command, because the repository used to sync to standalone Claude Design at claude.ai/design, which has closed. When a design system is missing from **Design systems** settings or is tagged **Standalone**, the next step depends on ownership.

An owner checks whether and how the design system can be moved, using the move guide, then looks in the settings again. A non-owner like Ravi asks the owner for the artifact's link, and sends them the guide if the design system hasn't moved:

```text
https://support.claude.com/en/articles/17440474-move-from-standalone-claude-design-to-claude
```